**Q: Why does Claude Code suddenly ask permission for `git status`? I work in a subfolder of a monorepo and I trusted that folder.**

Trusting only the subfolder is the cause. Claude Code 2.1.349 (December 16, 2026) changed Claude's `git status`, `git diff` and `git log` to ask first when you trust only a folder inside the repository. Auto mode was the exception and did not get the prompt. To avoid being asked, trust the repository's top folder. If that top folder happens to be your home directory, use the `--add-dir` option instead:

```bash
claude --add-dir ~
```

For a typical monorepo, trusting the top folder is the fix that applies.